Patching the authenticated user's Zoom Calendar settings can be done under `calendar:update:setting` or `calendar:update:setting:admin`, which makes it the only one of the three settings endpoints listed with an `:admin` form. Reading is listed with a single scope per endpoint: `calendar:read:setting` to get one specified setting and `calendar:read:list_settings` to list them all. This is how the Zoom plugin in Anthropic's knowledge-work-plugins repository records the settings scopes in its OAuth reference, `granular-scopes.md`.